Caching without configuration is what an Apple-platform app gets when it sends prompts to Claude from a `LanguageModelSession`. Nothing has to be added to turn the feature on, and no option exists for deciding where breakpoints go or which TTL (time to live) the cache uses. This is how Claude for Foundation Models handles prompt caching. The Swift package is in beta and targets the server-side language model API that Apple introduced for its Foundation Models framework in the OS 27 betas.